The `basis` field of the `role_assignment_granted` activity in the Claude Compliance API feed (`GET /v1/compliance/activities`) says why a role was granted automatically, and its example values include three tied to projects that hold a meeting's Claude Meetings notes. "meeting_invitee" is a person invited to the meeting. "meeting_owner" is the member for whom such a project was created. "meeting_sender" is the member whose request or Auto-join setting created such a project for someone else. Automatic grants recorded before the field existed (September 2026) omit `basis`.